A sports league's Go service uploads match statistics for Claude. Some come from files on disk, and others are assembled as strings. The developer notices that the string uploads go out with no file name and that every upload is sent as generic binary data.

Both results follow from how the Anthropic Go SDK treats uploads. File parameters in multipart requests have the type `io.Reader`, and the SDK sends the contents as a multipart form part. The file name is empty unless the reader has a `Filename()` or `Name()` method. A file from `os.Open()` has `Name()`, so `/data/stats/final.json` goes out as `final.json`, the portion after the last `/`. The content type is `application/octet-stream` unless the reader has a `ContentType()` method. To control both values in `client.Files.Upload()`, wrap the reader with `anthropic.File()`, which takes the reader, a file name and a content type.